**Strict tool use and structured outputs as alternatives to forcing**

Strict tool use and structured outputs are two Claude API features that can replace forced tool use while `tool_choice` stays at `auto`. They serve different goals. Structured outputs are for a response in a fixed JSON shape. Strict tool use is for tool inputs that match your schema, and it is set with `strict: true` on a tool definition:

```json
{
  "name": "get_weather",
  "description": "Get the current weather in a given location",
  "strict": true,
  "input_schema": {
    "type": "object",
    "properties": {"location": {"type": "string"}},
    "required": ["location"]
  }
}
```

Forced tool use refers to the `any` and `tool` types of `tool_choice`.